When a Claude agent works with money movements, account numbers, or numbers that someone else will depend on, Anthropic advises putting a ready-made passage into the system prompt verbatim rather than paraphrasing it. An agent that only deals with customer records also benefits, because the opening three sentences, which concern full account, card and government ID numbers, are relevant to any such agent. This passage is called the "Payments, account numbers, and financial records" block. The one sanctioned edit is removing its two payment sentences for agents whose job includes sending payments.